During an on-call shift, an operations engineer for a travel booking chatbot finds two unfamiliar entries in the logs. The streaming chat service recorded an event named `overloaded_error`, while a nightly job that calls the Claude API without streaming recorded HTTP status 529. He wonders whether he has two separate problems to chase.

They are the same condition reported in two forms. According to a reference answer in the Claude Cookbook guide on retrieval augmented generation (July 2, 2024), an `overloaded_error` event in a Claude API stream would normally correspond to HTTP status code 529 in a non-streaming context.

In practice, his streaming service has to watch for the `overloaded_error` event in the stream, and his non-streaming job has to watch for status code 529. He can map both to a single category in his dashboards and send them to the same handling code.